**When Claude offers no schedule for a recurring request**

You told Claude what to do and how frequently, for instance call briefs every weekday, but no schedule proposal appeared. Normally Claude suggests one, you look it over, and you confirm with the Schedule button. The fallback path goes through the Scheduled area: choose New task, followed by Create with Claude. Either route produces a scheduled task. These tasks carry their own approval mode, which is worth inspecting after creation because a new one may act without asking.